# Troubleshooting: A Text Did Not Reach the Assistant in the Claude Code iMessage Plugin

**Was it a direct message from someone not on the allowlist?** The plugin's `dmPolicy` setting, changed with `/imessage:access policy <value>`, governs such senders. The default, `allowlist`, drops their texts silently. Under `pairing` the sender receives a pairing code but the message itself is still dropped. Under `disabled` everything is dropped apart from self-chat, your texts to yourself, which always bypasses the gate.

**Was the handle entered in the right form?** Senders are identified by handle address, meaning an Apple ID email or a phone number in `+country` format. The number keeps its `+` and contains no spaces or dashes, as in `+15551234567`. Compare it with the top of the conversation in Messages.app, with `chat_messages` tool output, or, under `pairing`, with the pending entry in `access.json`.

**Was it sent in a group?** Groups start disabled and are enabled one at a time by chat GUID. Put the GUID in quotes, because the shell treats its semicolons as metacharacters.

```
/imessage:access group add "iMessage;+;chat123456789012345678"
```

A group disabled with `/imessage:access group rm` has to be added again.

**Is the group enabled but still silent?** iMessage lacks structured @mentions, so with the default `requireMention: true` a message must match a `mentionPatterns` regex. If no pattern is set, nothing matches.

**Did a recent change fail to apply?** The server normally re-reads `~/.claude/channels/imessage/access.json` on every inbound message. With `IMESSAGE_ACCESS_MODE=static` set, it keeps the configuration from boot.